**Questions and Answers: Reading Signals in Common Room Account Research**

These answers follow the interpretation guide in the account-research skill of the Common Room plugin, which explains what different account activities, or signals, mean.

**Does the age of a signal matter?**
Recency is the guide's first principle and the factor that it says matters most. A signal from yesterday far outweighs one from 6 months ago, and timestamps should always be noted.

**What happens when an account drops a competitor's product?**
The guide calls the removal of a competitive product from the account's stack a window of opportunity and gives it very high priority. It is a 3rd-party intent signal. In the same category, a tech stack change means that the account may need new integrations, and a website activity spike indicates an active research phase.

**Is a documentation view worth acting on?**
A view of a specific page shows research into a specific feature. The guide rates it high value on one condition: that it is tied to an expansion area. Another 2nd-party community signal, event registration or attendance, counts as a strong sign of engagement and intent.

**How long without a meeting is too long?**
No meeting in 90+ days means that the relationship is cooling, and the guide says to check in. A recent logged meeting signals an active relationship with context available.

**What does an open opportunity in the CRM call for?**
It marks an active deal, and the guide says to coordinate with the AE (account executive).

**Is it bad news when a champion changes jobs?**
A champion is a contact who supports the product inside an account. The guide leaves the outcome open and describes the job change as a "Relationship risk or opportunity".